# Troubleshooting: a first Claude request on Amazon Bedrock fails

Two problems can block a first request from a boto3 (Python) Bedrock Runtime client, the object that connects your code to Amazon Bedrock. One concerns credentials and the other concerns AWS regions.

## Symptom: the request stops with `NoCredentialsError`

**Cause.** Each request that the Bedrock Runtime client sends is signed with AWS credentials, and none have been set up.

**Fix.** Install the AWS CLI, then run:

```
aws configure
```

The AWS guide to CLI credentials describes other options if you prefer a different setup. Send the request again once the credentials are in place.

## Symptom: an error says that the model doesn't exist

**Cause.** This cryptic message can appear when the model is real but absent from your chosen region, because Amazon Bedrock doesn't offer every model in every AWS region. Suppose that Claude Sonnet is available in us-west-2 and your requests come from us-east-1. A request for that model ID fails.

**Fix.** Switch to an inference profile. An inference profile knows the regions in which a model is available, and AWS automatically routes a request made with it to a region where the model is hosted. The routing works even when you connect from a different region, which means that you no longer keep track of which models live where.

To get the right identifier:

1. Open the AWS Bedrock console.
2. Look under "Cross-region inference", which lists the inference profiles and their IDs.
3. Copy the inference profile ID for your chosen model and use it as `modelId` in your request.

Don't return to the main model catalog page for this value. The model ID shown there isn't the inference profile ID.